Setting a thinking token budget for Claude Opus 4.5 on Microsoft Foundry requires the hosting on Anthropic, since the Azure hosting lists only Claude Haiku 4.5 for this capability. The Anthropic hosting also covers Claude Haiku 4.5, and it includes Claude Sonnet 4.6 and Claude Opus 4.6 with deprecated status. The capability is extended thinking, which Messages API requests turn on with `thinking.type: "enabled"` and `budget_tokens`.